**What survives after Claude removes a Slack message**

Two things outlast a message that Claude removes from Slack on request. The session's transcript still contains the message, because removal from Slack doesn't touch the transcript. Replies also stay: where the removed message had opened a thread, Slack holds on to the replies under it. The Slack message itself can't be brought back. These are the consequences of asking Claude Tag to delete a message it posted, as in "`@Claude` delete that reply".